**Token lifetimes for scheduling**

*I'm writing timers for Claude Linked billing tokens. What durations should I plan around?*

Plan for two clocks. A customer's OAuth access token lasts at most 1 hour. Before it expires, send the customer's refresh token to the token endpoint and receive a new pair of tokens.

The second clock is longer and can't be reset by refreshing. A refresh token lasts at most 1 year, counted from the code exchange that happened when you linked the customer. Newly issued refresh tokens don't push that date back, so schedule linking the customer again before it arrives. These limits apply to Linked billing in Claude Platform OAuth, which is a Beta Service and can change.